**The GitHub MCP credential and the repository token**

The GitHub MCP credential and the repository's GitHub token are distinct items in a Claude Managed Agents session created from Java (beta). The first is stored in a vault, a credential container that the session attaches with `.addVaultId(vault.id())`. The second is written on the repository resource through `.authorizationToken(...)`.

```java
SessionCreateParams.builder()
    .addVaultId(vault.id()) // vault with the GitHub MCP credential
    .addResource(BetaManagedAgentsGitHubRepositoryResourceParams.builder()
        .url("https://github.com/org/repo")
        .mountPath("/workspace/repo")
        .authorizationToken("ghp_your_github_token") // repository token
        .build())
```

Agent and environment settings are omitted from this fragment.